`username` and `password` are the fields sent in `auth` for a Claude Tag Bundle credential of type `basic`. The `username` must be 1–512 bytes, so it can't be empty. The `password` can be up to 8,192 bytes. Values outside these limits get a `400` with no error code from the Claude Tag API, a beta that is available to Claude Enterprise organizations only.